The `name` and `description` fields (`Name` and `Description` in C# and Go) define a new Claude Managed Agents memory store, the beta resource that keeps text documents across sessions. In the Python SDK, with `client` as your API client:

```python
store = client.beta.memory_stores.create(
    name="User Preferences",
    description="Per-user preferences and project context.",
)
print(store.id)  # memstore_01Hx...
```

The agent receives the description and learns from it what the store contains. Keep the returned `id` (`ID` in C# and Go), a `memstore_...` value, because attaching the store to a session requires it.